Building a runner image, an engineer at a media startup bakes in her team's long-lived SSH key so that sessions can clone and push. The image is for Claude Code self-hosted environments (public beta on Team and Enterprise plans), whose runners execute model-directed code inside the company network.

The key should come out. A runner image shouldn't include long-lived SSH keys, cloud-provider credentials, or personal access tokens that grant more than a session needs. Credentials used during a session, such as push or API tokens, should be minted per session from the operator's wrapper script.

The wrapper can't cover the initial clone, because that clone happens before the wrapper runs. She handles it with a `checkout` lifecycle hook or, when all of a session's repositories are on github.com, with the runner flag `--use-anthropic-git-proxy`.